**First project with Claude's thinking feature. How do I separate the reasoning from the final answer in Python?**

A Claude API response carries a list of content blocks in `response.content`, and each block has a `type`. Loop over the list and branch on `block.type`. Blocks of type `"thinking"` keep their text in `block.thinking`, while blocks of type `"text"` keep the answer in `block.text`:

```python
for block in response.content:
    if block.type == "thinking":
        print(f"Thinking: {block.thinking}")
    elif block.type == "text":
        print(f"Response: {block.text}")
```

On Fable 5/5.1/5.2, Mythos 5/5.1/5.2, Opus 4.7+ and Sonnet 5+, the thinking text is empty unless the request included `thinking={"type": "adaptive", "display": "summarized"}`.